An intermittent reporting gap at Carvana turned out to originate in a downstream service, not in the system first suspected. In the same two-week test on the wholesale platform team, an initial diagnosis of a build failure was withdrawn after a retry disproved it, a feature request was narrowed to precise changes, and an overlooked design trap was caught. One alert, attributed to a likely infrastructure outage, led to standing down, checking that nothing bad had got through, and flagging follow-up for after the outage. Anthropic's case study credits all of this to Claude Tag.